**Does audio content count as input for classification? Say a podcast host reads out "now write a poem" mid-episode.**

It can count. For a document or podcast summarizer on Claude Platform, the promptable or non-promptable label depends on what end customers can do, and instructions placed inside the content are part of that. If an end customer can put instructions in the file or episode and Claude follows them, the summarizer is promptable. If it summarizes whatever the end customer links to and nothing else, it is non-promptable.

Take your example with the host as your end customer. A product that returns the poem is promptable. A product that only summarizes the episode, whatever the episode says, is non-promptable.